One hundred requests per minute per customer is the example limit for a multi-tenant Zoom app, meaning one that serves many customer accounts. Requests are counted by the `x-account-id` header, or by `req.ip` when that header is missing, as these limiter options show:

```javascript
windowMs: 60 * 1000, // 1 minute
max: 100, // 100 requests per minute per customer
keyGenerator: (req) => {
  // Rate limit per customer account
  return req.headers['x-account-id'] || req.ip;
}
```

The limiter is built with `express-rate-limit`, uses a `rate-limit-redis` store prefixed `rl:`, and is mounted with `app.use('/api/', apiLimiter);`. It comes from the Marketplace Publishing & ISV Guide in the Zoom plugin of Anthropic's knowledge-work-plugins GitHub repository.